**Diagnosing failed voice dictation in VS Code**

If dictating to Claude Code in VS Code fails because the speech service refused, dropped, or never established a connection, the logs are the place to look. The entries to search for contain `Speech-to-text`, and the Command Palette command that opens the logs is **Claude Code: Show Logs**. This step applies to `Dictation error: Couldn’t connect to the speech service`, `Dictation error: The speech service refused the connection`, and `Dictation error: The connection to the speech service was lost`.